`WithRawResponse` (C#), `option.WithResponseInto()` (Go), `.withRawResponse()` (Java) and `->raw` (PHP) are raw-response accessors in the Anthropic SDKs. In these four languages, they supply the request ID of a successful Claude API call, along with headers such as `anthropic-organization-id` and `anthropic-workspace-id`. For an error response, the ID sits on the SDK error: `RequestID` in C# and Go, `requestId()` in Java, and `getRequestID()` in PHP.